Learning to evaluate an agent's latency, the time the model takes to process a prompt and generate output, can begin with an example that actually runs. For the Claude API, such an example is available as a notebook that constructs the eval around a sample agent. Its address is https://platform.claude.com/cookbook/latency-optimization-latency-optimization, and it is part of the Claude Cookbook.